For a handover document at a freight brokerage, a developer is reconstructing why two old tools stopped working. The quote-letter writer ran on Claude 1 and the shipment-email sorter ran on Claude Instant, so he is searching the team mailbox for two separate announcements with two separate deadlines.

There was only one of each. On September 4, 2024, Anthropic notified developers using Claude 1 and Claude Instant models of their upcoming retirements, in a single deprecation covering both families. They also shared the retirement date, November 6, 2024, after which requests to them failed. The seven affected IDs were `claude-1.0`, `claude-1.1`, `claude-1.2`, `claude-1.3`, `claude-instant-1.0`, `claude-instant-1.1` and `claude-instant-1.2`, each with `claude-haiku-4-5-20251001` as the recommended replacement. His timeline needs one row, with a note that the dates apply to Anthropic-operated platforms such as the Claude API, while partner-operated platforms set their own.